**I read that N26 had already rolled out Anthropic's Agent SDK and finished deploying Claude Code. True?**

Not as Anthropic's N26 customer story told it. The Agent SDK appeared there as a plan: the bank intended to pioneer adoption of Anthropic's most advanced models and capabilities, including new Claude versions and the Agent SDK for addressing complex scenarios. Claude Code was described as work in progress. N26 was integrating it at the time to support its engineering teams and boost productivity.